**Decision guide: what smb-onboard does after an owner names a tool**

During setup of Anthropic's Small Business plugin, the smb-onboard skill has Claude ask which tools the owner uses. The skill's example transcripts, built around invented owners, show how the next move depends on the answer.

**If the bookkeeping ledger connects directly.** Claude runs `cash-flow-snapshot` straight away. In the happy-path sequence this run comes immediately after the ledger connection. Claude then connects a second tool, the mail service of the owner's choice, and only after that does the business interview begin.

**If the headache is customer follow-up.** Claude describes what it needs by function, a CRM (a system for tracking customers and leads) and the inbox, and does not open with platform names. This is the situation in Branch B, where the owner, Dev, says that leads slip through.

**If the named tool has no Cowork connector.** Dev's CRM is Pipedrive, which has none in the example, and Claude offers a choice between two routes:

- *Zapier connection.* Setup takes about ten minutes. Lead scoring and drafted follow-ups then work from inside Pipedrive.
- *CSV export.* The owner exports leads whenever a call list is wanted, and Claude works from that file.

**If the owner picks the CSV.** Claude accepts the decision and leaves the other route open. Its reply in the transcript is, "No problem — say "connect Pipedrive" whenever you want it." The conversation then moves to the next category, email, where the stated purpose is to surface customer threads waiting on a reply and to draft replies. Dev connects Gmail in about two minutes, and Claude starts pulling the three oldest unread customer threads.